A spike in cloud spend is easier to explain when it is lined up with whatever was running at that moment, whether a period of traffic, a deploy, or a job. Claude Cowork can make that same-window correlation while preparing a cost-anomaly report. The tool connection that enables it is the Datadog connector.